**Agent Skills and a team's way of working**

Agent Skills are written skills that let an agent reuse a team's ways of working. They connect to a rule in Claude Academy's checklist for human-agent teams: when you explain the same thing twice, turn it into written instructions for the agent. Claude Academy offers a tutorial on teaching Claude your way of working using skills, plus a course for engineering teams named "Introduction to agent skills."